While wiring a recipe app's meal-plan generator to the Claude API, a developer needs a string that identifies exactly one Kubernetes workload. He has been guessing with pod names and doesn't know what the cluster actually puts in its tokens.

With Workload Identity Federation (WIF) on Claude Platform, the pod presents a projected service account token, a JSON Web Token signed by the cluster. Its `sub` (subject) claim is built from the namespace and the Kubernetes service account name:

```text
system:serviceaccount:<namespace>:<service-account>
```

A pod that sets `serviceAccountName: inference-worker` in the namespace `inference` therefore receives a token carrying:

```text
sub: "system:serviceaccount:inference:inference-worker"
```

That is the value he needs. A federation rule, the Anthropic resource that matches token claims to an Anthropic service account, takes this string in the `subject_prefix` field of its `match` block.